**Workflow rules and sample data in the Canopy build plan**

Canopy is a JIRA-like project management application specified in `prompts/canopy/BUILD_PLAN.md`, a file in Anthropic's riv2025-long-horizon-coding-agent-demo repository. That repository was built for the AWS re:Invent 2025 demo and is now archived and no longer maintained. It holds an autonomous agent system that builds full-stack applications from GitHub issues, and the plan describes the app that the coding agent is to produce.

The plan separates statuses from status categories. There are three categories: To Do, In Progress and Done. The four default statuses map onto them, with In Review belonging to the In Progress category. Movement between statuses is unrestricted by default: an issue in any status can transition to any other.

Categories carry the logic. An issue counts as resolved once it sits in the Done category. Completing a sprint involves a check against the Done category, and Canopy's reports base their calculations on categories.

To help during development and for demos, the plan asks the agent to write a seed data function. It should generate 1-2 sample projects with 10-15 issues each, and those issues should have varied attributes. The function also creates 3-5 users to fill the assignee dropdown and 2-3 sprints covering the past, the present and the future. Several labels and components, some epics with linked child issues, and activity log entries complete the sample set.